**Enterprise Frontier Safeguards: bucket and key requirements**

Enterprise Frontier Safeguards (EFS), a beta feature set up per workspace in the Claude Console on Claude Platform, depends on two kinds of cloud resource: storage buckets and encryption keys. Only the bucket is mandatory. An organization must supply its own storage bucket to use EFS. Supplying its own encryption key, called a customer-managed key, is a choice. When a workspace has no customer-managed key attached, it uses an Anthropic-managed key.